Thinking off and effort that shifts between turns cannot be had together on Claude Haiku 5.5. Once `thinking: {"type": "disabled"}` is set, asking for a different level mid-conversation brings a 400 error from the Claude API. Under adaptive thinking the same request is accepted on supported platforms, and the prompt cache carries on. The feature involved is the per-message `output_config`.